**Q: Stuck on the `description` for a Claude Managed Agents agent that is both the boss and its own subagent. Which role do I describe?**

Describe both. When an agent in Claude Managed Agents (beta) has `{"type": "self"}` on its roster, the list of agents it can delegate to, it may be spawned as a copy of itself. Its `description` field can state the overall job first and then what a single copy should own. In a Python `client.beta.agents.create` call for a research assistant:

```python
description="Researches a question end to end. A copy can be spawned to own one well-scoped sub-question."
```

The opening sentence covers the agent's full job. The second defines a copy's share, which here is one well-scoped sub-question.